If an agent quits as soon as Claude stops talking, the result of a call still in progress never gets sent. That is why a Claude API loop handling slow calls marked `status: "running"` checks for unfinished calls before it exits, even when the response's `stop_reason` is `end_turn`. Such calls are known as async tools. They are an exception to the usual default of the beta SDK tool runner, which lacks support for them, so the loop must be hand-written.